An accountant at an importer that holds stock and pays suppliers in euros finished the cash and payroll entries yesterday. Today he wants to know when revenue, stock corrections and currency balances get handled. In the month-end checklist of the close-management skill, part of Anthropic's finance plugin in the knowledge-work-plugins repository, these belong to Close Day 2, written T+2, the second business day after month-end.

On T+2 he completes revenue recognition entries and deferred revenue adjustments and posts all remaining accrual journal entries. He completes both the accounts receivable (AR) and accounts payable (AP) subledger reconciliations. Inventory adjustments are recorded if applicable, which they are for his company, and foreign exchange (FX) revaluation entries are posted for foreign currency balances. Balance sheet account reconciliations only begin on this day; the checklist has them completed on T+3.